**Attestation vanished with no `cleared` event. What's the fallback?**

*My last stored Compliance API activity for the control is `attested`, the Security posture endpoint returns a `null` `attestation`, and none of the more specific cases apply.*

Most likely the attestation was cleared. In the daily check, a newest activity of `attested`, `changed`, or `renewed` with a `null` `attestation` that fits no earlier decision-table row gets the verdict Look into (row 15). Store a placeholder, which is a stand-in record kept apart from your stored activities, and flag it for review once.

A final catch-all, row 17, takes any other combination of activity and entry. It is also a Look into, flagged for review once. In both cases, act only when the next run that reads the organization shows it again.